Code and explanations, produced for any feature, fix, or script that an end customer chooses to describe, mark a product as promptable on Claude Platform. One user might ask for a bug fix and the next for a new script, and both receive what they described. Claude Platform classifies each offering as promptable or non-promptable by looking at what end customers are able to do. The typical product with this behavior is the coding assistant, a standard example of the promptable class.